An `AgentDefinition` entry in `SUBAGENT_CATALOG`, the Python dict of sub-agents in Anthropic's Agent SDK workshop (anthropics/agent-sdk-workshop), sets four fields: `description`, `prompt`, `tools` and `model`. The workshop's translator sub-agent shows all four:

```python
"translator": AgentDefinition(
    description=(
        "Translates text between languages. Use when you need to "
        "present content in a different language than the source."
    ),
    prompt=(
        "You are a professional translator. You will receive text "
        "and a target language. Produce an accurate, natural-sounding "
        "translation. Preserve tone and register. If a term doesn't "
        "translate cleanly, use the closest equivalent and note it "
        "in brackets."
    ),
    tools=[],  # translator works from the prompt, no tools needed
    model="haiku",
),
```

This specialist has no tools and runs on `"haiku"`.